A client can hold a plain connection open forever by staying silent or by stopping halfway through a request head, because nothing times out the head, nothing times out idleness, and any number of plain connections may exist. This gap belongs to `srt-proxy`, the standalone HTTP proxy in Anthropic's Sandbox Runtime. Other costs there do have ceilings: the memory and CPU a client can consume are limited, as is the time a CONNECT tunnel may occupy a slot without any request moving.